**`messages` in a follow-up MCP `sampling/createMessage` request**

`messages` holds the conversation history when a Model Context Protocol (MCP) server continues sampling after running tools. The order is the original user message, the assistant message with its `tool_use` blocks (the LLM's tool requests), and a user message with `tool_result` blocks (the outputs). `tools` is included again.

```json
"params": {
  "messages": [
    {"role": "user", "content": {"type": "text", "text": "What's the weather like in Paris and London?"}},
    {"role": "assistant", "content": [
      {"type": "tool_use", "id": "call_abc123", "name": "get_weather", "input": {"city": "Paris"}},
      {"type": "tool_use", "id": "call_def456", "name": "get_weather", "input": {"city": "London"}}]},
    {"role": "user", "content": [
      {"type": "tool_result", "toolUseId": "call_abc123", "content": [{"type": "text", "text": "Weather in Paris: 18°C, partly cloudy"}]},
      {"type": "tool_result", "toolUseId": "call_def456", "content": [{"type": "text", "text": "Weather in London: 15°C, rainy"}]}]}
  ],
  "tools": [{"name": "get_weather", "description": "Get current weather for a city", "inputSchema": {"type": "object", "properties": {"city": {"type": "string"}}, "required": ["city"]}}],
  "maxTokens": 1000
}
```

The client needs `sampling.tools`. Sampling is deprecated as of `2026-07-28`; new implementations SHOULD NOT adopt it.